An IT administrator at a plastics plant is drawing up a list of who owns what before the overnight production report goes live. He needs to know which duties fall to the software he installed and which fall to his own team.

The scheduling document of Claude for Manufacturing, a plugin in Anthropic's claude-plugins-official repository, splits the responsibility in two and says both halves have to hold.

The plugin provides a run that is safe to execute unattended. It asks nobody anything. It is idempotent, meaning a re-run for the same production day rewrites that day's report. It reports its own gaps rather than stalling on them.

The host provides the trigger, which is whatever wakes a Claude session on a cadence. That half belongs on the administrator's list, because the plugin ships skills, markdown that shapes how Claude works, and no running process.